**My admin settings don't have separate Policy, Requests, and Plugins pages**

*I'm an Owner trying to give a member's skill to our whole Claude organization, but all I see is one Plugins & skills page. Does that mean I can't do it?*

You can still do it on a Team or Enterprise plan, using the tabs on that page. In the **Policy** tab, check that **Publishing** is **Open** or **Requires review**. The member then selects **Publish to org** on their skill or plugin. If you require review, approve the request in the **Requests** tab. In the **Inventory** tab, find the published copy and set its default access. One label differs in this layout: the choices are **Installed by default** and **Required**.